# Cookbook: four short OpenTelemetry recipes for the Anthropic Go SDK

These recipes use the SDK's `option` package and assume that `provider` is an OpenTelemetry tracer provider already built by the program. The first three configure a client through `anthropic.NewClient`. The fourth attaches an option to one request.

**Recipe 1: hand a client its tracer provider.**

```go
client := anthropic.NewClient(option.WithTracerProvider(provider))
```

**Recipe 2: pick a content mode for traces.** The content mode is set with `option.WithOpenTelemetryTracesContentMode`. Its argument is a constant from the same package, for example `option.OpenTelemetryContentModeContent`, and it can sit beside other client options:

```go
client := anthropic.NewClient(
    option.WithTracerProvider(provider),
    option.WithOpenTelemetryTracesContentMode(option.OpenTelemetryContentModeContent),
)
```

**Recipe 3: keep some calls out of the traces.** Suppose a program answers chat messages and also runs a repetitive background job whose spans nobody reads. Build a second client for the job:

```go
quietClient := anthropic.NewClient(option.WithoutOpenTelemetry())
```

The traced client from Recipe 1 or 2 and this quiet client can exist together in one Go program, and each call site chooses which one to use.

**Recipe 4: label one call with a conversation ID.** `option.WithOpenTelemetryConversationID` works as a request option. It follows `ctx` and `params` in the Messages API call that it should tag:

```go
message, err := client.Messages.New(ctx, params, option.WithOpenTelemetryConversationID("conv_42"))
```

This call carries the ID `"conv_42"`. A chat program can keep one client and supply another ID on a call that belongs to another conversation.